**Q: Translating our Python raw-schema call to TypeScript. I just swap `json.loads` for `JSON.parse`, yes?**

The TypeScript pattern for Claude structured outputs skips manual parsing. In Python, you call `client.messages.create()`, take the text block and run `json.loads()` on it. In TypeScript, you call `client.messages.parse()`, wrap the schema with `jsonSchemaOutputFormat()`, and read `response.parsed_output`, which is already parsed.

```typescript
import { jsonSchemaOutputFormat } from "@anthropic-ai/sdk/helpers/json-schema";

const client = new Anthropic();
const response = await client.messages.parse({
  model: "claude-opus-5-6",
  max_tokens: 1024,
  messages: [{ role: "user", content: "Extract the email: john@example.com" }],
  output_config: {
    format: jsonSchemaOutputFormat({
      type: "object",
      properties: { email: { type: "string" } },
      required: ["email"],
      additionalProperties: false
    } as const)
  }
});
console.log(response.parsed_output);
```

The helper doesn't validate the response, so violations of unsupported constraints such as `minimum` go uncaught.